**Questions and answers: async use of the Anthropic Python SDK**

*Which package do I install to call the Claude API from Python?*
Run `pip install anthropic`, and bring it into your code with `import anthropic`.

*Does the SDK have an async client?*
It does. `anthropic.AsyncAnthropic()` creates one, whereas `anthropic.Anthropic()` gives you the synchronous client.

```python
import anthropic

async_client = anthropic.AsyncAnthropic()
```

*What HTTP library carries the requests?*
As of version 1.0, the `anthropic` package sits on `httpx2` and no longer on `httpx`. An async client uses the httpx2 backend unless you choose another.

*My workload runs a large number of async requests at once. Is there a backend meant for that?*
The aiohttp backend is the option for high-concurrency async work. Install the package with its extra, `anthropic[aiohttp]`, import `DefaultAioHttpClient`, and give an instance to the client's `http_client` argument:

```python
from anthropic import AsyncAnthropic, DefaultAioHttpClient

async with AsyncAnthropic(http_client=DefaultAioHttpClient()) as client:
    ...
```

*Is installing the extra enough to switch backends?*
Installation is one of two steps. Passing `DefaultAioHttpClient()` is the other, and it is what replaces the default httpx2 backend on that client.

*If some requests get a 429, do I need my own retry code?*
The SDK retries 429 responses by itself, with exponential backoff and 2 retries by default. It treats connection errors, 408, 409 and statuses from 500 upward the same way, and `max_retries` changes the count.